**Tag tools and list tools in the ActiveCampaign connector: a comparison**

The Claude marketplace listing for the ActiveCampaign connector says that users can organize contacts and add tags, alongside creating, editing, and sending email campaigns, building automations, and managing a sales pipeline. Two parallel families of tools relate to organizing contacts, one for tags and one for lists. The listing gives their names without descriptions, so the grouping below follows the wording of each name.

| Name pattern | Tag tool | List tool |
|---|---|---|
| Lists all items | `list_tags` | `list_lists` |
| Gets one item | `get_tag` | `get_list` |
| Gets one contact's items | `get_contact_tags` | `get_contact_list_memberships` |
| Creates an item | `create_contact_tag` | `create_list` |
| Updates an item | none among these five | `update_list` |
| Attaches a contact | `add_tag_to_contact` | `add_contact_to_list` |

Five tag tools and six list tools appear here, and the extra list tool is `update_list`. The names for attaching run in opposite directions: a tag is added to a contact (`add_tag_to_contact`), while a contact is added to a list (`add_contact_to_list`). The creation names differ too, since the tag version carries the word "contact" (`create_contact_tag`) and the list version does not (`create_list`). For a single contact, the tag tool is `get_contact_tags` and the list tool uses the longer term "list memberships" in `get_contact_list_memberships`.